**A slow function that needs fixing, not reviewing**

When the goal is a faster function in the file, "Can you suggest some changes to improve this function?" is the weaker prompt for Claude 4.6 and later models, since it draws suggestions. "Change this function to improve its performance." gets the modification made. The same pattern applies elsewhere in a codebase, as in "Make these edits to the authentication flow." Both stronger prompts open with a verb that orders the action, and they are examples of explicit instructions for Claude's tool use.